An exported `ANTHROPIC_API_KEY` or `ANTHROPIC_AUTH_TOKEN` takes precedence over the active profile of `ant`, the Claude Platform CLI. The active profile is the one that commands use when they don't name a profile. While either variable remains in the environment, API requests from such commands carry that key or token instead of the profile's credential. `ant` does not do this silently: it prints a note on stderr saying so.